*We call Claude Opus 5.5 through a partner cloud and never see `anthropic-thinking-prefix-mismatch`. Can we locate the bad request ourselves?*

You can, with hashes computed in your own client. A partner cloud's proxy is not guaranteed to forward that diagnosis header, and Anthropic hasn't published it, so it may change or stop anyway.

Under preserved thinking, Claude Opus 5.5 binds each thinking block to three parts of the request. Hash each one:

1. The canonical `system` prompt.
2. The `tools`, keyed by name.
3. The `messages` up to each replayed thinking block.

Log this digest with the conversation id and turn index. When a block is dropped or rejected, look for the request where the digest changed, which is the request after the edit. No header is needed.